No account is exempt from history verification on Claude Sonnet 5.6 or Claude Opus 5.6, so a harness that rewrites content before a thinking block cannot count on its account being skipped by the Claude API's prefix check. Sharing is limited too: a thinking block from either model is valid just for its producing account and linked accounts. Both rules are as documented for these models and still lack direct observation.